neimo., the regulatory research assistant from k-ID that is listed as a plugin in the Claude marketplace, answers questions in five named areas of children's digital safety. These are age thresholds, parental consent, data protection, advertising limits, and enforcement. According to its listing, neimo. handles questions on these topics across 200+ markets.